**Question:** After stripping thinking from the turns I keep past a compaction, one assistant message has an empty content list. Send it anyway? And do tool blocks need editing?

**Answer:** Drop the empty message, and leave tool blocks alone. With threshold compaction on the Messages API (beta header `compact-2026-01-12`), the keep-recent-turns pattern reinserts recent messages after the `compaction` block that holds the summary. Their text and tool blocks go back exactly as they were. Only the assistant turn's `thinking` and `redacted_thinking` blocks are removed, and if that removal empties the turn, the turn is left out of the message list. In Python, with `preserved_messages` holding the already filtered turns, one comprehension handles it:

```python
preserved_messages = [
    message for message in preserved_messages if message["content"]
]
```